**A coworker claims the Claude request size cap doubled to 64 MB. True?**

It went further than that. On October 28, 2026, Anthropic raised the maximum request size from 32 MB to 128 MB, which is four times the earlier ceiling. The increase covered two APIs, the Messages API and the Token Counting API, so a 100 MB request fits within the size limit of both.

Note the condition: the change was announced for the first-party Claude API. If you reach Claude through another platform, check that platform's own request limit before relying on the 128 MB figure.